Identifying an account and granting verification access to it aren't enough by themselves, because a third step, verifying, has to follow. An account whose status in Anthropic's Verification Portal is **Waiting for verification** or **Verification failed** hasn't been linked yet. Taken together, those three steps make up the process of linking a cloud account for Claude Platform, where the account can be an Azure subscription, an AWS account, or a Google Cloud project.